**I handled tool-list pagination in my agent setup script. Does the worker have to bother with it as well?**

Yes, both sides have to cover it. When an MCP server that you're wrapping as Claude Managed Agents (beta) custom tools paginates its tool list, declare every page on the agent, and have the self-hosted worker list those same pages.

The two lists are built separately. Your setup script decides which tools the agent knows about, while the worker answers only the tools registered with it. Suppose the agent has tools from three pages and the worker listed only the first. A call to a tool from page two, with no worker or client serving it, pauses the session with a `requires_action` stop reason until something posts the result.